**Q: My first Claude Tag morning brief showed up and it's a wall of text with the wrong things on top. Do I have to start over?**

No need. Reply in that brief's thread in your direct message with Claude and say what would make it more useful. Feedback can cover the format ("more scannable, always include links"), something to track over time ("each week, count how many questions in #sales-requests went unanswered for a day"), or what to prioritize ("messages from [names] first; skip routine posts in [channel]"). Then ask Claude to update the routine, the scheduled job that produces the brief, with your feedback, so the next brief fits how you like to work.